**Preflight checklist: starting a GitHub-connected Claude Managed Agents session in Ruby**

Go through these points before calling the beta method `client.beta.sessions.create` for an agent that needs both a mounted repository and the GitHub MCP server.

1. **The agent and the environment exist.** A session needs an agent that was created earlier, so have `agent.id` and `environment.id` ready. The agent declares the MCP server without authentication.
2. **A vault exists.** A vault is where MCP credentials are kept. `client.beta.vaults.create` builds one from a `display_name:` such as `"Alice"` and a `metadata:` hash such as `{external_user_id: "usr_abc123"}`, and the ID that comes back resembles `"vlt_01ABC..."`.
3. **The GitHub MCP credential is in that vault.** The session gets it when you attach the vault with `vault_ids: [vault.id]`.
4. **The repository is described as a resource.** A repository is made available by mounting it: add an entry of type `"github_repository"` to the `resources:` array.
5. **The repository's token is on the resource.** It goes in that entry's `authorization_token` field, which is a separate place from the vault.

With all five points met, a single call brings the pieces together:

```ruby
vault = client.beta.vaults.create(
  display_name: "Alice",
  metadata: {external_user_id: "usr_abc123"}
)
# ...add the GitHub MCP credential to the vault...

session = client.beta.sessions.create(
  agent: agent.id,
  environment_id: environment.id,
  async_tools: {type: "enabled"},
  vault_ids: [vault.id],
  resources: [
    {
      type: "github_repository",
      url: "https://github.com/org/repo",
      mount_path: "/workspace/repo",
      authorization_token: "ghp_your_github_token"
    }
  ]
)
```

If only one GitHub secret has been prepared, check points 3 and 5 again, since this setup uses a credential in each place.